Chen leaves a small server running on his laptop while he browses the web over lunch. He wonders whether a page he visits could talk to that local port.

The attack is DNS rebinding: a web page resolves its own hostname to `127.0.0.1` and reaches the local port. The Managed Agents MCP server quickstart (TypeScript, anthropics/claude-quickstarts) closes it with two checks in `src/server-http.ts`:

- It answers 421 unless the `Host` header is one it was told about, which means the loopback names by default or the names in `ALLOWED_HOSTS`.
- It answers 403 to any request carrying an `Origin` header that is not in `ALLOWED_ORIGINS`.

Server-to-server MCP clients send no `Origin`, so the second check only stops browsers. If Chen later tests through a tunnel such as ngrok or cloudflared, he adds the tunnel's hostname to `ALLOWED_HOSTS` to get past the 421.